**Using an earlier Fable version in Claude Code**

To work on a Fable release older than 5.2, give Claude Code the model's ID. Providers other than the Anthropic API take their own model ID, or you can pin the version with the `ANTHROPIC_DEFAULT_FABLE_MODEL` environment variable. Anthropic API users type `/model claude-fable-5` for Fable 5 or `/model claude-fable-5-1` for Fable 5.1, which needs Claude Code v2.1.257 or newer. Starting directly on Fable 5.1 looks like this:

```bash
claude --model claude-fable-5-1
```